Midway through each lesson, a language-immersion app inserts fresh instructions, and for hard grammar questions it raises effort on a single message. The developer is now choosing backups for refused requests and has Claude Sonnet 5 and Claude Opus 4.8 in mind.

Server-side fallback (beta, Claude API) requires each model in a `fallbacks` list to support `system` messages when the request makes mid-conversation changes. Claude Sonnet 5 doesn't support them, so it can't be listed on those requests. Per-message effort is itself a `system` message, which rules out Claude Sonnet 5 even when effort is the only thing changed.

Claude Opus 4.8 behaves differently: it ignores per-message effort and returns no error, so the raised effort has no effect on an attempt that it runs. Any model listed must also be among the requested model's permitted fallback models.